One Docker image serves two purposes at a plant identification app: it runs the chat feature, and it now runs a TypeScript script that links the company's Amazon S3 bucket to Claude. The developer added an admin token to the container, yet the script doesn't appear to be using it.

The image still sets `ANTHROPIC_API_KEY`. With that variable and `ANTHROPIC_AUTH_TOKEN` both present, the Anthropic TypeScript SDK sends the API key, as the other Anthropic SDKs do. Admin API requests for customer-owned storage in Enterprise Frontier Safeguards (EFS, in beta) call for an access token with the `org:admin` scope, from an account that has the admin role. The fix is to clear the key before the script starts:

```bash
unset ANTHROPIC_API_KEY
export ANTHROPIC_AUTH_TOKEN="<org:admin access token>"
```

The token is short-lived, so a later 401 error means getting a new one.